A workload has an identity provider's JWT on disk and wants the Anthropic SDK to exchange it for a Claude API token through Workload Identity Federation. It can describe the exchange in JSON, pointing `identity_token` at the file and setting the authentication `type` to `oidc_federation`:

```json
{
  "version": "1.0",
  "authentication": {
    "type": "oidc_federation",
    "federation_rule_id": "fdrl_...",
    "service_account_id": "svac_...",
    "identity_token": {
      "source": "file",
      "path": "/var/run/secrets/anthropic.com/token"
    }
  },
  "organization_id": "00000000-0000-0000-0000-000000000000",
  "workspace_id": "wrkspc_...",
  "base_url": "https://api.anthropic.com"
}
```

Saved as `configs/production.json` in the SDK's configuration directory, this becomes a federation profile named `production`.